The phase 1 prompt of the "How We Claude Code" workshop, in Anthropic's anthropics/cwc-workshops repository, sets Claude two tasks in a fixed order. First comes a brainstorm with the user about who the audience for the bill-splitting app is; the user's words are "help me brainstorm with me on who the audience is". Only after that does the prompt ask Claude to interview the user in depth about what to build. The workshop's README sums up this phase as an interview-driven brainstorm that produces a product spec.